`RawJSON()`, `JSON.ID.Raw()` and `JSON.ExtraFields["my_field"].Raw()` are three calls in the Anthropic Go SDK that return raw JSON from a Claude API response as a string. The first covers the entire response, the second a property the struct defines, and the third a property it doesn't define. They give access to undocumented response properties. Below, `message` is a response struct such as the result of `client.Messages.New()`:

```go
whole := message.RawJSON()
id := message.JSON.ID.Raw()
extra := message.JSON.ExtraFields["my_field"].Raw()
```